**Listing and handling files inside a Google shared drive**

Searching within one shared drive means identifying it with `driveId`, setting `corpora=drive`, and adding `includeItemsFromAllDrives=true` plus `supportsAllDrives=true` to the `files.list` request. Acting on a single file there is simpler: get, update, copy, delete and download each need just the last of those flags. Exporting is different, since `files.export` has no such parameter. The google-drive-api skill in Anthropic's claude-tag-plugins gives these Google Drive API v3 rules for `supportsAllDrives`.